Students in a coding bootcamp run their instructor's Claude Code command to start an assignment. They see three database names, do not know how they differ, and pick at random. The instructor needs the choices to explain themselves without turning into a lecture.

AskUserQuestion, the tool a slash command uses to ask the user a multiple-choice question, gives each option a description. The interactive-commands reference of the command-development skill (plugin-dev plugin, anthropics/claude-plugins-official) recommends that a description explain what the option means and mention key benefits or trade-offs, so that the user can make an informed decision. It should be kept to 1-2 sentences.

The reference's own example shows the scale:

```markdown
  - MongoDB (Document store, flexible schema, best for rapid iteration)
  - Redis (In-memory, fast, best for caching and sessions)
```

Each line says what the database is and what it is best for.